One real turn, sent through your model gateway under the Azure identity that your servers will have, is the check to complete before you rely on Microsoft Entra ID tokens from a self-hosted Claude Managed Agents server. The identity has to match because the token names the server's own identity, and any required app role is assigned to it. The setup under test is the `azure` credential supplier.